Copying a URL pattern tripped up Ingrid, a developer at a seed supplier. She wanted to follow just one strand of a run as a stream, so she appended `/events/stream`, as she does for the whole run.

Session threads use a shorter path in the beta Bedrock API, documented in the Claude Platform docs:

```
GET /anthropic/v1/sessions/{session_id}/threads/{thread_id}/events
GET /anthropic/v1/sessions/{session_id}/threads/{thread_id}/stream
```

The first, List Session Thread Events, lists the thread's events. The second, Stream Session Thread Events, streams them, and `/stream` follows `{thread_id}` directly with no `/events` in between. The session-level stream is the one that ends in `/events/stream`. On both thread endpoints, Ingrid handles `user.tool_result` and `agent.tool_result`, since a built-in tool call's result can be either event.